**Q: If I'm asked to cut Claude API costs and every candidate saving is tiny, shouldn't I recommend *something*, maybe a cheaper model, so the report isn't empty?**

Don't. The cost-optimization workflow ranks candidate levers and applies a floor, and when nothing clears that floor the correct result is "no changes recommended". That counts as a successful outcome, and the report should say it plainly. Manufacturing a lever to fill space carries a real risk: model choice is a tradeoff that changes what the model can do, and a cheaper model that fails still bills its tokens plus the retry. The report isn't empty either, since it still contains the baseline, the token profile and the levers skipped with their reasons.